**Course profile: AI Fluency for Scientists (beta)**

AI Fluency for Scientists is a beta course on Claude Academy. It is a structured program that teaches scientists how to approach their work in an AI-fluent way.

*Audience.* The course is written for working scientists in the life sciences, whether they work at the bench, computationally or in the clinic. No prior AI experience is needed.

*Format.* There are 40 lessons, which take about 3 hours in total. A single lesson runs 2 to 7 minutes, and most lessons are hands-on exercises done in Claude. Finishing the course does not earn a completion badge.

*Abilities taught.* By the end, a learner should be able to do three things:

- Get help analyzing sensitive data without sharing the data.
- Ask for answers that can be checked, with the code, assumptions and sources shown.
- Hand off a whole workflow, and test whether the result can be trusted.

*Things built.* The exercises leave the learner with three working results:

- A workspace where Claude already knows the learner's research, so it no longer has to be explained.
- An agent that finds new papers in the learner's field and reports every week.
- A five-task benchmark that shows whether a new model is better at the learner's own work.

The benchmark answers a specific problem. New models come out often, and their public scores say little about one scientist's tasks, so the course gives each learner a repeatable measurement of their own.